User Profiles became generally available in version 1.16.0 of the Anthropic Python SDK, released on 2026-10-20. The next day, version 2.1.0 (2026-10-21) added enforcement status, enforcement actions and a filter to user profiles. Version 2.4.0 (2026-11-02) then added `user_profile_id` to two other resources, External Keys and Workspaces.